A developer of a travel planning app keeps an internal table of every Claude Platform feature the product uses, with a column for data retention terms. She is about to let Claude reason more on complex itineraries and less on simple airport questions, and the new row in her table is empty.

The feature is adaptive thinking, in which Claude decides for each request whether to think and for how long. Its status for zero data retention (ZDR) is eligible, with a condition: restrictions apply to Covered Models. Her entry should carry both parts, and she should check whether the model the app calls is a Covered Model. The applicable endpoint is `/v1/messages`.

To use adaptive thinking on a supported model, she includes this field in the Messages API request:

```json
"thinking": {"type": "adaptive"}
```